**One click on "run" is not approval for everything**

Graham administers an internal assistant for a property-management firm. When the model calls a tool directly, staff see a confirmation prompt. When the model writes a script, they approve it once, and every action inside it then goes through unasked. He wonders whether that gap is intended.

It is not how programmatic tool calling in the Model Context Protocol (MCP) should work. In this pattern, model-written code runs in a sandbox, and a broker forwards its function calls to MCP servers. That broker is still the MCP host for spec purposes. It should apply the same human-in-the-loop confirmation policy to sandbox-originated calls as to direct tool calls, and approving a script does not grant blanket approval for each tool call it makes at runtime.

Graham's developers should run brokered calls through the existing policy. They may offer categorical approval for a script run, provided the broker still evaluates every call against that grant.